Entries in Claude Code's `sandbox.network.allowMachLookup`, the array of extra XPC and Mach service names for the macOS sandbox, support a wildcard. A single trailing `*` matches a prefix, and `"*"` alone matches every service. The sandbox doesn't confine what matched services do for sandboxed commands. This example allows every service under the `com.apple.CoreSimulator.` prefix:

```json
{
  "sandbox": {
    "network": {
      "allowMachLookup": ["com.apple.CoreSimulator.*"]
    }
  }
}
```